A wrong or slightly different issuer URL can break Claude API federation for Idira Secure Workload Access (SWA) in two ways. If the token's `iss` is your SWA trust domain's URL but the federation issuer's `issuer_url` differs from it, make them identical, trailing slash and all; this is the fix for `jwt_issuer_mismatch`. If the rule's issuer carries the Kubernetes cluster's URL where SWA's belongs, that is the first thing to rule out for `jwt_kid_not_in_jwks`, with key rotation and caching to examine once the URL checks out. Both reasons appear for failed Workload Identity Federation exchanges.